After an infrastructure engineer tidied up access rules at a construction-estimating company, two back-end calls broke together. The one that asks whether a contractor still pays for Claude usage and the one that disconnects a contractor both began returning `401`.

These calls are the status check (`GET /v1/user_profiles/{id}`) and the unlink endpoint (`POST /v1/user_profiles/{id}/unlink`) of Linked billing, a feature of Claude Platform OAuth, which is a Beta Service. Both authenticate as the app's operator service account, with an access token from Workload Identity Federation. Both answer `401` when the credential is missing, when it is invalid, or when its federation rule doesn't grant `workspace:developer`.

The engineer should confirm that the `authorization: Bearer` header carries a valid token, then inspect the federation rule that issued it. `workspace:developer` is the default scope, so a rule edited to drop it has to grant it again.